**Where users see the outcome of a one-click action**

Someone who clicks a button such as "Send payment reminder to ACME Corp for Invoice #2024-001" in the email-agent demo finds the outcome in the conversation itself. A fresh message carrying the result is added to the chat, and the interface updates to match. The demo, which lives in the `claude-agent-sdk-demos` repository, covers this behavior in its Actions Specification (v2) as step five of the action lifecycle, titled "Result Displayed."